Two checks are worth making before a Claude Enterprise organization uploads a new Plugin version. First, the set of files has to contain a manifest. Second, the manifest's `name` has to match the existing Plugin's `name`. The manifest is the file at this path within the Plugin:

```
.claude-plugin/plugin.json
```

Both requirements come from the Create Plugin Version endpoint of the Claude Plugins API, `POST /v1/organizations/plugins/{plugin_id}/versions`.